Interleaved thinking is the name for Claude's reasoning between tool calls. Progress updates, a related feature whose display is in beta on the Messages API, occupy the same stretch of a task but aren't reasoning: they're short notes addressed to the person who watches the agent. On a model that supports progress updates, such as Claude Opus 5.6, one response can hold interleaved thinking, progress updates, or both together.